Getting a complete video conferencing experience onto a web page without building video layouts, controls or participant management is the job of a pre-built UI library that needs only minimal code. The Zoom plugin's `ui-toolkit/web` skill, found in the anthropics/knowledge-work-plugins repository, names this as a difference from the raw Zoom Video SDK. The library that it describes in these terms is the Zoom Video SDK UI Toolkit.